`client.beta.messages.create` is the Anthropic Python SDK method for calling PubMed through the Messages API's MCP connector, which is in beta. The `mcp_servers` parameter gives the server's URL and name, `tools` holds an `mcp_toolset` that refers to that name, and `betas` carries the beta flag.

```python
import anthropic

client = anthropic.Anthropic()

response = client.beta.messages.create(
    model="claude-sonnet-5-5",
    max_tokens=4096,
    messages=[{"role": "user", "content": "Find recent papers on CRISPR gene editing in cancer treatment"}],
    mcp_servers=[{"type": "url", "url": "https://pubmed.mcp.claude.com/mcp", "name": "pubmed"}],
    tools=[{"type": "mcp_toolset", "mcp_server_name": "pubmed"}],
    betas=["mcp-client-2025-11-20"]
)
```